JetBrains' multi-agent approach supports several coding agents within one consistent IDE interface. It rests on the view that developers differ in their preferences and that different tasks may call for different AI capabilities. Anthropic's case study says the Claude Agent integration also aligns with JetBrains' philosophy of using the best innovations, whether developed internally or with Anthropic, so that developers have best-in-class tools and the power of choice.